**In the chat or on supraise.com: where each step of Shopping by Supraise happens**

Shopping by Supraise is a Claude plugin for shopping across major US retailers. Its listing draws two lines: one between what is done in Claude and what is done on supraise.com, and another between what is open to anyone and what needs a Supraise account.

| Activity | In Claude | On supraise.com |
|---|---|---|
| A purchase | Nothing is bought | The user reviews and pays |
| A gift plan | It can be created, and it stays paused | The user turns it on |

For purchases, the listing states: "Nothing is bought inside Claude". The user always reviews and pays on supraise.com, and only then does Supraise order from the retailer.

Gift plans follow a similar pattern. A gift plan sets up gifts either once or on repeat, and the recipient can be the user, someone the user knows or a stranger. A plan made during a conversation with Claude remains paused until the user activates it at supraise.com.

The second line concerns accounts:

| Works without an account | Needs a Supraise account |
|---|---|
| Searching | Carts, checkouts, orders and gift plans |

A person with no account can still look for products through Claude. Creating a repeating gift for a friend takes an account, and starting it takes a visit to supraise.com.